`trigger` is the option that decides when tool result clearing (`clear_tool_uses_20250919`) activates. Tool result clearing is a context editing strategy in the Claude API, in beta under the `context-management-2025-06-27` header, that removes old tool results from the prompt. Clearing starts once the prompt exceeds the `trigger` threshold. The default is 100,000 input tokens, and the value can be given in `input_tokens` or in `tool_uses`. This Python edit lowers the threshold to 30,000 input tokens:

```python
{
    "type": "clear_tool_uses_20250919",
    "trigger": {"type": "input_tokens", "value": 30000},
}
```